**Q:** I can't change the JVM startup flags on this box, but my Java app has to reach Claude through `proxy.example.com` on port 8080. How do I set that programmatically?

**A:** Give the Anthropic Java SDK's client builder a `java.net.Proxy` that holds the hostname and port:

```java
import com.anthropic.client.AnthropicClient;
import com.anthropic.client.okhttp.AnthropicOkHttpClient;
import java.net.InetSocketAddress;
import java.net.Proxy;

AnthropicClient client = AnthropicOkHttpClient.builder()
    .fromEnv()
    .proxy(new Proxy(Proxy.Type.HTTP, new InetSocketAddress("proxy.example.com", 8080)))
    .build();
```

Don't worry about the `HTTP` in `Proxy.Type.HTTP`, because that type carries HTTPS requests too. One more step applies when the proxy asks for a password: call `proxyAuthenticator()` on the same builder in addition to `proxy()`.